`anthropic-workspace-id` is the response header to compare when confirming that two Claude API requests ran in one workspace, which cache diagnostics requires before it can compare their prompts. Look at the header on both responses. Claude Models on Google Cloud (Anthropic managed) uses a different check: compare the workspace ID that appears in the two request URLs. A workspace mismatch on either platform produces `previous_message_not_found`.